Kwame, a test engineer, is writing a check that flags any unexpected value among an agent's memory tool settings. To do that, he needs the complete set of values that can show up.

His agent is a Managed Agents agent on Amazon Bedrock, read through the `anthropic_beta_bedrock_agent` data source of the Anthropic Terraform provider (public beta). In the memory toolset, `tools.memory_toolset_20261030`, each entry of `configs` identifies its tool with one of seven strings:

```
"memory_list"
"memory_read"
"memory_search"
"memory_write"
"memory_str_replace"
"memory_append"
"memory_delete"
```

These seven identifiers are the available values of both `name` and `type`, and `type` holds the same value as `name` in every entry. One list therefore covers both attributes in Kwame's check. The provider is beta pre-release software, and breaking changes may require updates to his configuration later.